Mateo maintains a web library and has Qodo review feedback waiting on his latest change. He would like to see what is still unresolved and then decide how much of the fixing to supervise himself.

With the Qodo Skills plugin in Claude Code, he needs to be on a branch with an open pull request. There he says any one of these phrases:

```
resolve pr
qodo fix
fix qodo issues
```

The resolver, the plugin's qodo-pr-resolver skill, then displays the outstanding issues and lets him choose between two modes: manual review or auto-fix. The open pull request is part of the condition because the skill pulls Qodo review comments from open pull requests. Mateo sees the list of issues and picks the mode that suits the change.